"Variants, then cases" sums up the layout of an extra hillclimb results page, a static HTML page built beyond `report.html`. In an eval hillclimb a Claude app is improved round by round, and each version that gets scored is a variant. The page opens its results with a table holding one row per variant. A second table follows, and it holds one row per eval case.